**Decision guide: remove, disable, or reset a Claude Tag channel**

Claude Tag puts Claude in Slack channels, and the Claude Tag API (in beta, for Claude Enterprise organizations only) offers three ways to step back from a channel. Choose according to what should survive.

| Goal | Action |
|---|---|
| The channel is being retired after using Claude | Remove it |
| Its sessions or memory are no longer needed | Remove it |
| Claude should stay out of the channel | Change the channel's settings to turn Claude off |
| Settings should be cleared, sessions and memory kept | Do a channel reset |

Removal wipes the channel's data from Claude Tag, including settings, sessions, and memory (what Claude retains about the channel from one session to the next). An organization owner can perform the identical operation in claude.ai. Slack itself is untouched: the channel isn't deleted, archived, or altered, and neither are its messages.

Removal is the wrong tool for blocking Claude. Once removed, a channel holds no settings of its own, so whether Claude is on comes from an inherited value, such as the Slack workspace's. Removing the channel leaves that value as it was. An inherited "off" means Claude remains off. An inherited "on" means Claude replies the next time someone mentions it, and that mention sets the channel up afresh under a new ID, without its own settings and without the memory that was deleted.

A channel shared across an Enterprise Grid calls for extra caution. Looking at the workspace's inherited `enabled` setting doesn't settle the question there. When Claude has to stay off in such a channel, keep the channel in Claude Tag and limit Claude in it.